**Indirect prompt injection and the places untrusted text must avoid**

Indirect prompt injection is the reason a Claude API application restricts where it puts text that other people can edit. A shared `AGENTS.md` or `CLAUDE.md` file and stored memory are typical sources. If the user wouldn't expect Claude to trust such text, it stays out of `role: "system"` messages and out of the text of user messages. In new conversations, it also stays out of the top-level `system` prompt. The text reaches Claude only inside a `tool_result` block, the block that holds a tool's output.